Three tiers named `a`, `b` and `c`, each reporting a separate `status` of `"inactive"`, appear in the example profile that the Claude API's Get User Profile endpoint returns. They are nested under `tiers` within `cyber`, next to a `requirements` field (null) and a `status` field (`"active"`). Alongside `cyber` is a second key, `efs`, whose example value is null. The object that contains both `cyber` and `efs` is `programs`.